**Will a higher output cap make Claude tasks more expensive?**

A low cap on output looks like a saving, yet in Anthropic's internal tests lifting the cap to 64,000 did not raise the cost per solved task. Turns beyond that length were rare: 7 in roughly 18,000. The finding is directional, not a promise. The symptom that calls for the change is a Claude API attempt ending with `stop_reason: max_tokens`, and the parameter to change is `max_tokens`, with 64,000 as the value.